"Average of averages" is a pitfall listed by the `/validate-data` skill in Anthropic's knowledge-work-plugins data plugin: averaging pre-computed averages gives wrong results when group sizes differ. In the skill's illustration, Group A has 100 users with average revenue of $50 and Group B has 10 users with average revenue of $200. The wrong answer is ($50 + $200) / 2 = $125. The right one is the weighted average, (100*$50 + 10*$200) / 110 = $63.64. The skill says to always aggregate from raw data and never average pre-aggregated averages.